**Do I need a separate Claude Code hook for each thing I want verified before Claude stops?**

One `Stop` prompt hook can cover several conditions. List them in the prompt and spell out the JSON the evaluating model should return:

```json
{
  "hooks": {
    "Stop": [
      {
        "hooks": [
          {
            "type": "prompt",
            "prompt": "You are evaluating whether Claude should stop working. Context: $ARGUMENTS\n\nAnalyze the conversation and determine if:\n1. All user-requested tasks are complete\n2. Any errors need to be addressed\n3. Follow-up work is needed\n\nRespond with JSON: {\"ok\": true} to allow stopping, or {\"ok\": false, \"reason\": \"your explanation\"} to continue working.",
            "timeout": 30
          }
        ]
      }
    ]
  }
}
```

`$ARGUMENTS` stands for the hook input JSON. When the model returns `"ok": false` because Claude shouldn't stop yet, Claude receives the reason and keeps working, unless the response also sets `impossible: true`. `SubagentStop` hooks use the same format to judge whether a subagent should stop.